**What should our drift check look at after enabling Claude Tag read-only mode?**

*We were about to delete the nightly reconciliation job, since manual edits are locked now. Any reason to keep it?*

Keep it, and point it at Claude Tag Bundles, which give Claude access to things such as repositories. Read-only mode allows some Bundle changes, so people can still widen Claude's access while the mode is on.

Have your pipeline, meaning the scripts or Terraform configuration that call the Claude Tag API (beta, Claude Enterprise organizations only), compare four things in each Bundle with what it set: repositories, plugins, credentials, and domains. This comparison catches some of the allowed changes, so a clean result doesn't prove that nothing was changed.